**I want to swap one Linked billing tester for another in a single edit. What order works in the Claude Console?**

Treat it as two actions, because they save differently. Both happen in the **Test users** list under **Who can link** on the app's **Settings** tab.

Adding takes two clicks: **Add** after you enter the Claude account's email address, then **Save changes**. Removing takes a confirmation with **Remove** and needs no **Save changes**.

The Console won't remove a saved test user while the tab has unsaved changes. If you've already added the newcomer, click **Save changes** or **Discard** before removing the other person. Removing first avoids that block. Keep in mind that removal ends every connection to your app that the person approved. Linked billing is in beta.